Grace, a paralegal on a Windows PC, notices that sessions in one project act as if her files aren't there. No message appears, and the project still lists a folder. It started after her office moved Claude Desktop from a cloud provider to Claude Enterprise.

On Windows, a migrated project can list a folder located inside the Claude app's own data folder. Claude leaves that folder out of every session in the project and shows no message about it.

To check, Grace opens the project and holds the pointer over each folder name under **Context** to see its path. If a path contains `cowork-user-files\Projects`, she fixes it in this order:

1. Add the folder she wants to use under **Context**.
2. Move any files from the incorrect folder into the new one.
3. Remove the incorrect folder from the project.